Responsibility for the finished work stays with the person who collaborates with Claude, as does the last word on which material is kept, which is modified and which is discarded. The person also contributes their own domain knowledge, creativity or point of view. The AI Fluency Framework on Claude Academy gathers these actions into the step called Integrate, which follows Describe, Discern and Refine in the Description-Discernment loop.